For continuous integration (CI) of a commerce agent, Anthropic's "A guide to the anatomy of effective commerce agents" (September 2, 2026) recommends gating on the pass rate over a few trials, on cache hit rate, and on cost per turn. It also calls it good practice to run the full eval suite nightly and before every release. According to the authors, Ali Shazal and Matthew Koen, those full runs are where cross-team regressions are caught.